An AI feature under deep legal review ends up with two documents that do different jobs. One, the AIA, is the governance record describing the AI system itself, and it is generated with `/ai-governance-legal:aia-generation [feature]`. The other is a product-legal decision doc, the feature risk assessment or FRA, whose role is to frame the decision. The AIA command is run alongside the FRA or right after it whenever an AI feature prompted the assessment. That handoff is specified by feature-risk-assessment in the `product-legal` plugin of Anthropic's `claude-for-legal` repository.